**Has anyone compared a hand-coded Claude agent with the tool runner on the same task? I worry the results would differ.**

Anthropic's tool-using agent tutorial makes that comparison in Python with `claude-opus-5-6`. A calendar agent with two tools, `list_calendar_events` and `create_calendar_event`, is asked to check Monday, March 30, 2026 and book a conflict-free one-hour planning session. The version built on `client.beta.messages.tool_runner()`, the SDK's beta abstraction over the tool loop, shows output identical to the hand-written multi-tool loop: it finds the 2pm to 3pm meeting and schedules 10am to 11am. The code is what changes. It runs to roughly half as many lines, the manual loop is gone, and each tool's schema sits beside its implementation.